**So I've been poking at blockchain data in Claude through Allium, and I'd love to keep the results and show my team. Am I right that I can save things and share a link?**

Yes, that is right. The Allium connector's listing in the Claude marketplace describes five things you can do with results. You can save them as Explorer queries, which is the listing's name for saved queries. You can also add charts, build dashboards, and schedule refreshes. For sharing, the listing says you can share public links, so keep in mind that the links it describes are public ones.